# Decision guide: MCP tool search in Claude Code behind an LLM gateway

MCP tool search spares Claude Code from loading every MCP tool upfront. On the wire it uses `defer_loading` tool fields, `tool_reference` blocks and an `anthropic-beta` header value. An operator of a gateway that proxies Claude Code has four options.

**Support it.** Forward the `defer_loading` fields and `tool_reference` blocks together with their `anthropic-beta` value. Claude Code expects all of these to pass through for tool search to work.

**Change nothing.** On v2.1.305 or later, a `400` or `422` that names tool search, or whose cause Claude Code doesn't recognize, leads to a resend without those fields and blocks. If that succeeds, the rest of the conversation omits them, and developers work with MCP tools loaded upfront. The gateway can see another rejection and retry whenever Claude Code tries tool search again.

**Switch it off at the client.** `CLAUDE_CODE_DISABLE_EXPERIMENTAL_BETAS=1` turns tool search off, but it reaches further. It also removes `context_management`, `output_config.task_budget`, `output_config.format` (v2.1.287 or later) and beta tool fields such as `strict`. The standard tool fields `name`, `description`, `input_schema` and `cache_control` are still sent.

**Disable the other betas and keep tool search.** On v2.1.227 or later, managed settings can keep tool search on under that variable. The result depends on the connection:

| Connection | Effect of the override |
| :- | :- |
| Direct, without the HIPAA configuration | The tool-search beta header, `defer_loading` and `tool_reference` are still sent |
| Gateway set with `ANTHROPIC_BASE_URL` | The same |
| Cloud provider | None |
| Signed in through a Claude apps gateway | None |
| Session with the HIPAA configuration | None, and tool search stays off |